A hospital system's staff attorney needs a quick answer on whether an offer can go out today. The hiring-review skill of Anthropic's employment-legal plugin (GitHub repository anthropics/claude-for-legal) puts the verdict near the top of its output template:

```markdown
## Hiring Review: [Candidate] — [Role] — [Jurisdiction]

**Overall:** [Clear to send | Changes needed | Escalate]
```

Six sections follow: jurisdiction, classification (exempt or non-exempt), restrictive covenants such as non-competes, jurisdiction-specific requirements, the offer letter, and action items listing the changes needed before sending.

The output also carries a jurisdiction-assumption note. The review applies the rules of the employee's work jurisdiction, and those rules vary materially by state and locality. If the candidate's work location changes, or the role spans jurisdictions, the review may not apply as written. Should the candidate move before starting, the attorney should not assume the verdict still holds.